`defaultEnabled` is a field through which the author of a Claude Code plugin can make the plugin start turned off. A plugin set this way still installs, but it stays off until you enable it yourself. You have two ways to do so: open `/plugin` in a Claude Code session and turn it on from the **Installed** tab, or run the enable command in your shell.

```bash
claude plugin enable <name>
```